# Line-by-line commentary on a Claude Messages API cURL command

Here is a complete raw HTTP request to Claude, followed by notes on each part.

```bash
curl https://api.anthropic.com/v1/messages \
  -H "Content-Type: application/json" \
  -H "x-api-key: $ANTHROPIC_API_KEY" \
  -H "anthropic-version: 2026-10-21" \
  -d '{
    "model": "claude-opus-5-6",
    "max_tokens": 16000,
    "messages": [
      {"role": "user", "content": "What is the capital of France?"}
    ]
  }'
```

**The URL.** `https://api.anthropic.com/v1/messages` serves streaming and non-streaming calls alike.

**The three `-H` lines.** They set `Content-Type` to `application/json`, `x-api-key` to the key, and `anthropic-version` to `2026-10-21`. A streaming call repeats all three unchanged.

**The shell variable.** `$ANTHROPIC_API_KEY` has a value because `export ANTHROPIC_API_KEY="your-api-key"` was run earlier. Anthropic's cURL examples have no other setup step.

**The `-d` argument.** It carries the JSON body, which in this basic request has three fields. `model` is `claude-opus-5-6` and `max_tokens` is 16000. `messages` is an array with one object, whose `role` is `user` and whose `content` is an ordinary string.

**The field that is absent.** Adding `"stream": true` to the body changes the form of the reply to a stream of Server-Sent Events (SSE). Anthropic's streaming example keeps the model `claude-opus-5-6` and raises `max_tokens` from 16000 to 64000:

```json
{
  "model": "claude-opus-5-6",
  "max_tokens": 64000,
  "stream": true,
  "messages": [{"role": "user", "content": "Write a haiku"}]
}
```